When one response in Claude Code is noticeably slower and more expensive than the ones before it, a possible cause is that an action invalidated the prompt cache and the cache is rebuilding. The prompt cache holds content that the API processed earlier so it can be reused. Users do not have to manage it themselves, since Claude Code takes care of prompt caching automatically except when it has been disabled.